# One "unknown" bar hiding two problems

On a wind farm operator's dashboard, label failures are grouped by explanation only, and the bar for a missing explanation mixes unrelated events. The data comes from an AI security server that receives Inference hooks file frames (Claude Enterprise only, with file checks in beta).

Two `sensitivity_labels.type` values carry a `reason`, and they point at different causes:

- `unreadable`: the file can hold a Microsoft Purview label, but something in the file kept Anthropic from reading one. Reasons are `encrypted`, `legacy_binary`, `damaged`, `too_large`, or `null`.
- `not_checked`: Anthropic didn't read the labels, or the read didn't finish. Reasons are `time_limit`, `failed`, `not_supported`, or `null`.

Since `null` (no other reason fits) occurs under both, group by the pair in Python:

```python
result = frame["file"]["sensitivity_labels"]
key = (result["type"], result.get("reason"))
```

The dashboard then shows `("unreadable", None)` apart from `("not_checked", None)`.